**Questions and answers about Computer Use**

**What is Computer Use?**
It is an Anthropic-built collection of tools that allow Claude to interact with a complete desktop computer environment.

**What kinds of tasks does it let Claude perform?**
Three kinds stand out. Claude can access websites and browse the internet. It can operate desktop applications. It can also carry out tasks that depend on moving through a visual interface.

**How does this compare with a text-only interaction?**
The range of possible work grows dramatically. In a text-only exchange, Claude works with text alone. Computer Use gives Claude a desktop to act in, including its applications and visual interfaces, so tasks that depend on those interfaces come within reach.

**Why is Computer Use of interest to people building AI agents?**
It is a real-world agent implementation, and it shows the principles that make agents effective. Together with Claude Code, Anthropic's coding assistant for the terminal, it demonstrates four of them:

1. Tool integration and usage
2. Multi-step task execution
3. Environmental interaction
4. Autonomous problem-solving

**Which Anthropic application lets Claude browse the web and work in desktop programs?**
Computer Use does. Browsing the internet and interacting with desktop applications are both among the things its tools allow Claude to do.